The information kiosk at a ferry terminal builds its requests in three ways. Timetable questions switch reasoning off, fare disputes get a fixed reasoning allowance, and announcements begin with a few words already written in Claude's turn. The developer plans to point all three at Claude Fable 5.

None of them carried over. When Claude Fable 5 and Claude Mythos 5 launched on June 9, 2026, adaptive thinking was their only thinking mode, and these patterns were unsupported:

- `thinking: {"type": "disabled"}`, the off switch.
- Manual extended thinking budgets, such as `thinking: {type: "enabled", budget_tokens: N}`, which returned a 400 error.
- Assistant prefill, meaning a response started by the caller, which also returned a 400 error.

Before sending to `claude-fable-5`, the kiosk drops the off switch and the budget, and it removes the prewritten opening words from the assistant turn.